**How to lay out a commerce agent's request for prompt caching**

These steps follow Anthropic's "A guide to the anatomy of effective commerce agents" (September 2, 2026), which names prompt caching the largest cost-reduction candidate for commerce agents. Writing to the cache carries a premium of roughly 1.25x, and a cached prefix pays for itself on its second use. Caching is prefix-based: a request reads from cache up to the first byte that differs from a previous request, so order matters as much as content.

1. **Start with the global segment.** It holds most of the system prompt and the tool definitions. Keep it byte-identical across turns and sessions, and put a cache breakpoint at its end.
2. **Follow with the session segment.** Per-user context and conversation history differ between sessions but stay stable within one.
3. **End with the volatile segment.** Anything that changes within a session, such as the current time or current page, goes last. Use a tagged block in the newest user turn or, on models that support mid-conversation system messages, a system-role message appended to the messages array.
4. **Load skills as tool results.** Skills, the procedures an agent learns when needed, should not be appended to the system prompt. Delivered as a tool result, the skill body lands in the conversation prefix and is cached with it.
5. **Roll breakpoints forward.** A request allows a limited number of them, so move the newest one to the end of each user turn. Each round then reads the accumulated history from cache, including long tool results such as search responses.

The mistake the authors see most often is a timestamp or the current page at the top of the system prompt, which silently breaks the cache on every request. High-volume customer-facing applications can reach very high cache levels on the cheapest, default 5-minute expiration.